**`get_page_text` in the browser use tool**

`get_page_text` is a member of `browser_toolset_20260801`, the Claude API's browser use toolset that your application runs in its own browser. It returns the page's visible text as plain text and prioritizes the main article content. Its only parameter is the optional `tab_id`, which defaults to the active tab. The member suits articles, documentation and other text-heavy pages. It differs from `read_page`, which returns the accessibility tree with a reference tag on each element.